**Q: Did Factory just run everything through Claude 3 Opus?**

It did not. In Anthropic's case study on Factory, the company split the work of its Droids, its autonomous software engineering systems, between two Claude 3 models. Claude 3 Opus handled tasks that required heavy reasoning and complex decision-making. Claude 3 Haiku took the high-volume tasks that still required good reasoning but needed to be very fast. The case study says this pairing let Factory create AI systems able to handle the ambiguity and complexity inherent in large-scale software development.